**Why yesterday's approval no longer works**

On Monday, Farah reviewed the command that a marketplace wanted to run for a Claude Code plugin and saved its hash in her notes. On Tuesday she passed that hash to the install, and Claude Code displayed a command again.

This is how `claude plugin install --accept-command <sha256>` is meant to behave. The flag, available in Claude Code v2.1.271 or later, takes the `sha256` that an earlier `--json` run reported in `shownCommand`. That hash is acceptance for exactly one combination of command, plugin and marketplace catalog. If any of the three changed after the command was displayed, Claude Code doesn't accept the hash and shows the command again. A change fetched by the run's own marketplace refresh counts too.

Farah should read the command now on screen, then re-run from her own terminal with its `sha256`.